An engineering manager on Claude for Teams asks developers to tick a spreadsheet box whenever Claude Code helped with a pull request, and half of them forget. PR attribution, part of contribution metrics in the Claude Code analytics dashboard at claude.ai/analytics/claude-code, does that detection itself. Once contribution metrics are enabled, Claude Code analyzes pull requests merged into any branch. It takes the lines each PR added and matches them against Claude Code sessions that edited the same files, which identifies the code written with Claude Code.

Contribution metrics are in public beta on Claude for Teams and Claude for Enterprise and cover repositories on github.com. They leave out usage through the Claude Console API or third-party integrations. Organizations with Zero Data Retention or customer-managed encryption keys see usage metrics only, as do repositories on GitHub Enterprise Server.